**Backups with Claude's text editor tool: when in the flow, and where in the code?**

Take the backup before the change is made. For important files the rule is firm: always create backups before allowing edits to them.

A good home for the logic is the set of helper functions that read, write and modify files, which you write as the first step of implementing the tool. Anthropic's text editor tool (type `text_editor_20250728` on Claude 4 and later models) runs in your environment, so Claude only requests a `str_replace`, `create` or `insert` through the Messages API and your code does the writing. With backup functionality built into those helpers, the application has an earlier copy of the file to recover from when an edit turns out to be a mistake.